**Linked account field: change it or leave it?**

*Creating a key for the Claude Academy course "Building with the Claude API". The form has something called Linked account. What goes there?*

Keep your own account. That's the setting the course uses for Linked account in the Claude Console's Create key dialog, which opens from Create key on the API keys page.

For the other fields, the course uses 'Anthropic Course' as the Name, a period such as 30 days for Expires, and Default workspace for Scope. Any of these fields may be missing from your dialog, since what's shown depends on your organization and role.